**Which scan outcomes clear a build, and what happens otherwise**

An unscanned build may advance, and so may one whose scan completed with `pass` or `warn`. Every other outcome, such as `fail` or a scan still `processing` at the pipeline's deadline, means the new build stays unpromoted for that run. The run is not over at that point: it saves the version's ID and continues to the request that sets the served version. A Claude Enterprise Plugins API pipeline reads these outcomes from the version's `content_scan` object, both before pinning in setup and before promoting a build.